**How to write an action template for the Email Agent Demo**

These steps follow the action-creator skill in Anthropic's Email Agent Demo. An action template is a TypeScript file that defines a one-click email operation for the chat interface.

1. **Parse the request.** Identify the user's context (their vendors, customers or teams), the operation they need, the parameters that change on each run, and how often they will use it.

2. **Name the file.** Use kebab-case (lowercase words joined by hyphens) and describe the user-specific operation, so `forward-bugs-to-engineering.ts` is preferred to `forward-email.ts`. Save it in `agent/custom_scripts/actions/`.

3. **Import the types.**

```typescript
import type { ActionTemplate, ActionContext, ActionResult } from "../types";
```

4. **Export `config: ActionTemplate`.** It needs a kebab-case, user-specific `id`, a `name` for UI display, a `description` and a `parameterSchema`. An emoji `icon` is optional. Each schema property has a type (string, number or boolean) and a description, may add `enum` or `default`, and mandatory ones go in the `required` list.

5. **Export `handler`.** It executes the operation through `ActionContext` methods inside try-catch. The success path calls `context.notify` and returns `success: true` with a `message`, and `data` and `refreshInbox: true` are optional. The failure path logs the error and returns `success: false`.

```typescript
export async function handler(
  params: Record<string, any>,
  context: ActionContext
): Promise<ActionResult> {
  try {
    context.notify("Action completed successfully", {
      type: "success",
      priority: "normal"
    });
    return {
      success: true,
      message: "Action completed successfully",
      refreshInbox: true
    };
  } catch (error: any) {
    context.log(`Action failed: ${error}`, "error");
    return { success: false, message: `Failed: ${error.message}` };
  }
}
```